Coding through dialogue is one example of a capability that opens up when a language model is paired with a conversational interface, meaning one driven by natural dialogue rather than rigid commands. Left on its own, a model has no external context and cannot act independently, so complex tasks are difficult for it. This account of standalone language models comes from Accenture's outlook in the 2026 State of AI Agents report, published by Anthropic.